**How to configure a customer support agent in an Agent SDK workshop breakout**

These steps apply to the Python breakout exercises in Anthropic's `anthropics/agent-sdk-workshop` repository, where an agent is defined by editing the breakout's `config.py`.

1. **Enable the `support` tool category.** A tool category is a named bundle of pre-built tools. This one supplies `lookup_customer`, `get_ticket`, `list_open_tickets` and `add_ticket_note`, working from `customers.json` and `tickets.json`. It suits customer support and account management agents.

2. **Add `knowledge` if replies should cite internal docs.** That category contributes `search_knowledge_base` and `read_document`, which read `knowledge_base.json` and `documents.json`.

3. **Write the instructions.** `SYSTEM_PROMPT` holds the main agent's instructions. Most of the iteration on a breakout agent happens in this setting, so expect to revise it more than the others.

4. **Set a starter task.** `DEFAULT_TASK` is shown when you press Enter at the prompt. Neither it nor `SYSTEM_PROMPT` has a single default across the workshop; both defaults vary.

```python
TOOL_CATEGORIES = ["support", "knowledge"]

SYSTEM_PROMPT = (
    "You are a support agent. Look up the customer and the ticket "
    "before answering, and cite the internal document you relied on."
)

DEFAULT_TASK = "List the open tickets and suggest which to handle first."
```

5. **Learn the full tool names.** The complete name of a tool is built as `mcp__<category>__<tool>`. With the configuration above, `lookup_customer` becomes `mcp__support__lookup_customer`, and `read_document` becomes `mcp__knowledge__read_document`. The middle part is always the category that the tool belongs to.